Extended thinking's model list on Claude Platform has five entries: `claude-mythos-preview`, `claude-haiku-4-5-20251001`, `claude-opus-4-5-20251101`, `claude-opus-4-6` and `claude-sonnet-4-6`. Its status is deprecated on the last two. This legacy feature, which sets a thinking budget through `budget_tokens`, runs on the Claude API, Amazon Bedrock, Amazon Bedrock (bedrock-runtime), Claude Platform on AWS, Claude Models on Google Cloud (Anthropic managed and Google managed) and Microsoft Foundry. The models differ by platform: Amazon Bedrock and Microsoft Foundry hosted on Azure offer it only on Claude Haiku 4.5.